**Q: What type do I declare on the left of `client.messages().createStreaming(params)`? I tried `Message` and it won't compile. Synchronous Claude client, Java.**

Declare it as `StreamResponse<RawMessageStreamEvent>`. On a synchronous client in the Anthropic Java SDK, `createStreaming` gives you a stream of events rather than a finished `Message`. Import the type from `com.anthropic.core.http.StreamResponse`, open it in a try-with-resources block, and call `stream()` to go through the chunks:

```java
import com.anthropic.core.http.StreamResponse;
import com.anthropic.models.messages.RawMessageStreamEvent;

try (StreamResponse<RawMessageStreamEvent> streamResponse = client.messages().createStreaming(params)) {
    streamResponse.stream().forEach(chunk -> IO.println(chunk));
}
```

Here `params` is your `MessageCreateParams`. The `IO.println()` call is JDK 25 style. On an earlier JDK (the SDK supports Java 8 and later), write `System.out.println(...)` in its place; the API calls stay identical.